Florists who use a sympathy-card wording app can link their own Claude organization so that their requests bill them. The app's developer needs a server-side way to ask whether a given shop is linked right now.

Claude Platform OAuth (a beta service) answers this through the customer's user profile, the record that the app's organization created to link that shop. Call `GET /v1/user_profiles/{id}` from the back end, with the profile ID (`uprof_…`) in the path and the app's client ID in `oauth_app_id`. Use plain HTTP, because the SDK doesn't send `oauth_app_id`.

```bash
curl "https://api.anthropic.com/v1/user_profiles/uprof_01HV9Z?oauth_app_id=clid_01ABcDeFgHiJkLmNoPqRsTuV" \
  -H "authorization: Bearer $ANTHROPIC_AUTH_TOKEN" \
  -H "anthropic-version: 2026-10-21" \
  -H "anthropic-beta: user-profiles-search-2026-08-30"
```

Here `ANTHROPIC_AUTH_TOKEN` holds the access token of the app's operator service account. Set it only where cURL runs, or the SDK and CLI would use it in place of federation.